**Our legacy service is one folder in a big monorepo. Will the code-modernization plugin notice that?**

Check 6 (Scope boundary) of the `modernize-preflight` command exists for this case. Every downstream command assumes that `legacy/$system`, the directory holding your code, is the entire system. When it is really one directory in a larger repository, such as a monorepo module, one solution folder or a subsystem sharing includes with siblings, the command calls that assumption the most dangerous in the run, and nothing else checks it.

Preflight first resolves any symlink. It then looks for a repository, solution or reactor root above the directory, and for manifests or includes inside it that reach outside. If the system is a standalone repository, the whole check is one line saying so.